A litigator who asks "what are we missing to prove [claim]" is posing a question that one skill in Anthropic's litigation-legal plugin is designed to take up. The same skill is intended for users who want an element-by-element mapping, a proof chart, an element chart, a claim chart, or a contention on infringement or invalidity. Within the anthropics/claude-for-legal repository, that skill is named `claim-chart`.